After a first year of successful pilots, a strategy consultant's client asked what should come next. The consultant looked for a company that had stated its own next steps and found N26, the fully licensed digital bank that uses Claude. In Anthropic's customer story, N26 named three areas of focus looking ahead. The first was scaling its existing automations. The second was tackling more intricate customer interactions with advanced models and agentic capabilities, in order to enhance customer journeys. The third was growth and engagement initiatives, which included rapid onboarding of new products and features along with personalized and contextual insights for customers. The consultant presented these as N26's stated priorities at the time of the story, not as results it had already achieved.